**What changes, and what doesn't, when a new model is released**

Conversation history, `thinking` and `max_tokens` need no attention when an agent on Claude Managed Agents (beta) adopts a newly released Claude model, because the service handles all three. The switch is made on the agent definition, the server-side record of the agent's configuration. It shows up in the next session created, although some cases continue on the old model. The field that selects the new model is `model`, written `Model` in the C# and Go SDKs.